To let the sessions of a Claude Managed Agents deployment read a memory store without writing to it, the store has to be mounted as a read-only filesystem. In the beta deployments API this is done with `"access": "read_only"`; leaving `access` out gives `read_write`. Only a store from the caller's own organization and workspace can be attached. It is referenced by its `memstore_...` ID in the `memory_store_id` field of a `memory_store` entry in the deployment's `resources` array.